**Making Claude Code wait for a forked skill**

The subagent of a `context: fork` skill can run in the background, but Claude Code holds for its result in several situations. It does so under the Agent SDK or the `-p` flag, when a session-scoped scheduled task uses the skill as its prompt, and when the skill is invoked again before a previous run has finished. Setting `CLAUDE_CODE_DISABLE_BACKGROUND_TASKS` to `1` has the same effect, though it disables other background task features too. To request waiting for one particular skill, put `background: false` in its frontmatter.